A freelance designer has several client decks due this week: one for a software launch, one for a plant nursery, one for an astronomy club and two more that call for something cool or something soft. She wants a starting look for each.

Five of the 10 pre-set themes in the theme-factory skill, from Anthropic's anthropics/skills repository, cover this range. The skill describes Arctic Frost as a cool and crisp winter-inspired theme and Desert Rose as soft and sophisticated dusty tones. Tech Innovation is a bold and modern tech aesthetic, Botanical Garden is fresh and organic garden colors, and Midnight Galaxy is dramatic and cosmic deep tones. She can view them all in `theme-showcase.pdf` and then have the chosen theme's colors and fonts applied to each deck.